Nobody at a three-person board-game marketplace has ever run a certificate authority. Faced with a checklist of extensions, key sizes and signature rules, the founder asks whether she must learn all of it before connecting her internal MCP server.

She can skip it. The setup component of MCP tunnels on Claude Platform (research preview, access by request) generates compliant certificates automatically. It produces two:

- a CA certificate using ECDSA P-256, valid for 5 years
- a server certificate using RSA 4096-bit, with a wildcard Subject Alternative Name (SAN), valid for 90 days

The wildcard SAN, of the form `*.<tunnel-domain>`, covers all of the tunnel's routes. The detailed certificate requirements apply only to teams that issue certificates through their own PKI. The date for the founder to track is the server certificate's 90-day validity, which is far shorter than the CA's.